**Letting Claude Cowork work with your systems**

Claude Cowork can do more when it works directly with the systems a person already uses, and that person stays in control of permissions and access. A hiring manager preparing a new-role intake can set up this access before running the prompt. The feature is called connectors, and its location in Cowork is Customize → Connectors.